**Tracking Claude's whole response to one prompt in Claude Code**

All the work Claude does for a single prompt is called a turn, and a Claude Code mod can follow one from beginning to end through `turn.start`, `turn.step`, and `turn.complete`. To tie the three together, use `e.turnId`, which names the turn across them. The opening moment is observe-only: a hook (event handler) can watch the turn begin but can't change it. From Claude Code v2.1.299, a subagent's turn announces itself too, marked by `e.agentId`. The event for that opening moment is `turn.start`.